No customer or individual is named in the weekly oncall digest, the one-screen version of the handoff written for a broad audience. And when an incident was handled in a restricted Slack channel, a report points to that channel with a link instead of quoting what was said there. Both instructions form a single writing rule in the report template of the `oncall-handoff` skill, part of the claude-tag-oncall plugin in anthropics/claude-tag-plugins.